Every Bundle has been checked and cleaned, yet Claude still loads the plugin in Slack. Where else could it be? An admin or a member may have added it to a channel, or it may be attached to a workspace or to all of Slack. Open claude.ai and remove it from those places. They can be missed by a sweep that lists Claude Tag Bundles (which load plugins into Claude's sessions) and reads their plugins with the Claude Tag API, a beta available only to Claude Enterprise organizations.